Stopping new API keys from being created on Claude Platform is an organization admin's decision, and it can be broad or narrow. For a stop across the entire organization, turn off **Allow creating new API keys**. To affect nothing but keys scoped to the default workspace, turn off **Allow creating new API keys in default workspace**. Both controls are in the Claude Console at `platform.claude.com/settings/security`, the Security page.